**Q: How do I make a Claude Code self-hosted runner register with Anthropic rather than via the Agent Proxy? Flag or env var?**

Either works, but network access comes first. Reopen the runner's direct access to the Anthropic API before anything else, and accept that this also lets its sessions reach the API without the self-hosted Agent Proxy. Then start the runner with the `--no-agent-proxy-session-tokens` flag, or set this environment variable to `1`:

```bash
export SELF_HOSTED_RUNNER_NO_AGENT_PROXY_SESSION_TOKENS=1
```

The runner's registration and its own calls to Anthropic then skip the proxy, while its sessions still go through it. If the runner itself can't reach the proxy or doesn't trust its listener certificate, set `SELF_HOSTED_RUNNER_SKIP_AGENT_PROXY_CHECK=1` in place of that flag or variable.